Owner, lifecycle stage and lead source on a HubSpot contact are treated as fields the user manages, so one skill in Anthropic's Small Business plugin is instructed never to overwrite them. That same skill is limited to four writable contact properties and told to leave all the others alone. The four are `email`, `firstname`, `lastname` and `company`, and the skill working under this limit is `crm-autopilot`, from the anthropics/knowledge-work-plugins repository.